**`tab_id` and the active tab**

`tab_id` names the tab that a browser action should target. In a driver for the beta browser toolset in Anthropic's Python and TypeScript SDKs, every member (action method) that accepts a `tab_id` is required to operate on that named tab. A related rule covers the state report returned by `_browser_state` (TypeScript: `browserState`): whenever at least one tab is open, exactly one of them must be active.